**Quick check on Claude Managed Agents: which `networking` option affects the web tools, and is a domain list on the tool enough once I pick it?**

Only `limited` does. Among an environment's `networking` choices, it is the single one that restricts `web_fetch` and `web_search`, the web tools in `agent_toolset_20260401`. Under any other choice, the environment's network setting does not hold them back, so restrict them through the toolset configuration.

With `limited` networking, the tool's domain list is not enough by itself. A site that an enabled web tool needs belongs in two places: in `allowed_domains` for the web tool, and in the environment's `allowed_hosts`. If an agent reads release notes from one project's website, for example, that site goes in both lists.